**Implementation note: two guarantees that your handler has to supply**

The Claude API text editor tool is client-executed. Claude sends a `tool_use` block, your code acts on local files, and your code answers with a `tool_result`. The API is stateless and the filesystem is maintained by your application, so the rules that protect file content hold only if your handler implements them. Anthropic hosts no sandbox for this tool either.

The first rule concerns `create`. It writes `file_text` to `path` even when a file is already there, replacing its content. Take a backup whenever the file exists.

The second concerns `str_replace`, which carries `path`, `old_str` and `new_str`. Exactly one match is required. Zero matches and multiple matches are both errors.

In this Python sketch, `target` is a path already resolved and confirmed to be inside the project root, since the model-supplied `path` is untrusted:

```python
import shutil

def create(target, file_text):
    if target.exists():
        shutil.copy2(target, target.with_name(target.name + ".bak"))
    target.write_text(file_text)

def str_replace(target, old_str, new_str):
    text = target.read_text()
    found = text.count(old_str)
    if found != 1:
        raise ValueError(f"expected 1 match, found {found}")
    target.write_text(text.replace(old_str, new_str))
```

Counting comes first because Python's `replace` would otherwise change every occurrence, or silently change none. The caller converts the exception into an error result, which gives Claude what it needs to recover:

```json
{"type": "tool_result", "tool_use_id": "...", "content": "expected 1 match, found 2", "is_error": true}
```